**Token failure in the middle of an MCP tool call**

Authorization through a workload authorization grant, the beta `wag` credential type in Claude Managed Agents, can break while a tool call is being made. Either the MCP server turns the token down, or Anthropic is unable to obtain a valid one. A failure while connecting produces `session.error`, but a failure at this stage is reported on the tool result. Look for an `agent.mcp_tool_result` event that has `is_error` set (`IsError` in Go and C#, `isError` in PHP and Java).